**Q: How detailed can I get about the layout and contents when I ask Claude for an Excel investment model? My partners are picky about both.**

Very detailed, on analysis and on formatting. You can request base, upside and downside scenarios, sensitivity analysis on growth and exit multiple, a risk assessment, and a comps table (comparable public companies and where they trade). Claude Academy's example prompt adds this formatting instruction:

```
Use sophisticated private equity formatting with premium visual quality, an intentional color scheme, working formulas, frozen panes, and conditional formatting.
```

You can also aim a component at the issue that matters most in your deal. The same prompt asks for a risk assessment focused on customer concentration.